Priya runs the proxy that sits between her company's developers and the model API. Her usage dashboard needs one row per coding session, so she wrote a script that opens every request body and guesses which requests belong together. Claude Code sends a header that replaces this guesswork. Version 2.1.86 (March 27, 2026) added `X-Claude-Code-Session-Id` to Claude Code's API requests so that proxies can aggregate requests by session without parsing the body. Priya can group her log lines on that header's value and retire the parser.

A second header serves a different job. When a developer reports a request that timed out, she looks at `x-client-request-id`, which Claude Code 2.1.84 (March 26, 2026) added to API requests for debugging timeouts. Running `claude --version` on a developer's machine shows whether the installed version is recent enough to send each header.